**`--restricted`: which tools Claude Code removes**

`--restricted` starts Claude Code in a restricted mode intended for evaluation harnesses. It requires v2.1.248 or later. The mode removes WebFetch along with the built-in tools that run commands or code. To keep one of the removed tools, name it individually in `--tools`.

```bash
claude --restricted -p "query"
```

The flag doesn't block every route to command execution. Hooks, plugins, and MCP servers that you pass with flags can still run commands.